**Rare pauses favor refreshing, constant pauses do not**

How often a conversation stalls decided which way of keeping a prompt cache warm was cheaper on Claude Sonnet 5.5. In Anthropic's triage benchmark, stalls of 6 minutes or more ahead of each turn made the 1-hour cache setting the less expensive choice. Stalls of 6 to 32 minutes on one turn in twenty gave the alternative a 16% average saving, and on one turn in ten an 8% saving. The alternative is the Claude API's 5-minute cache, held open by keep-alive requests that refresh it.